**Human review of business rules in the code-modernization plugin**

The code-modernization plugin for Claude Code, kept in the GitHub repository anthropics/claude-plugins-official, helps move a legacy codebase to new code. Part of that work is a catalogue of business rules, written to `analysis/$system/BUSINESS_RULES.md`, where `$system` is the name of the system being modernized. Each rule is a card. A card opens with a `### RULE-NNN` heading and carries a Priority and a Confidence. Some cards also carry a suspected defect or an SME question, meaning a question for a subject-matter expert.

Agents mined these rules, and a second agent checked every citation. That process still cannot settle whether a rule is *right*. A truncation may be intended or may be a defect, and a threshold may or may not still be the policy. Only someone who knows the business can say.

The plugin's `modernize-review` command closes that gap. It has a person confirm or correct the rules that depend on judgement, and it records each answer so that the plan and the build honor it. Its arguments are `<system> [flagged|p0|all]`: the system's name, then an optional scope.

The rule catalogue and the person's verdicts are kept apart. The command puts its questions in a pop-up and never edits `BUSINESS_RULES.md`. Answers go into two other files in the same folder, `analysis/$system/RULE_REVIEWS.json` and `analysis/$system/RULE_REVIEWS.md`. When `RULE_REVIEWS.json` already exists, the command reads it first, skips every rule that was already decided, and reports how many it skipped.